**`workflows.enabled` in self-hosted Claude Managed Agents 0.20.0**

`workflows.enabled` is the server setting that turns dynamic workflows on or off in self-hosted Claude Managed Agents. Release 0.20.0 has them on by default. That default affects rollback: after the first workflow run, the only way back to an earlier release is to restore a backup, which loses later writes. Set the value to `false` until you're sure you'll keep 0.20.0. On Kubernetes it goes under `server.config` in the server values file:

```yaml
server:
  config:
    workflows:
      enabled: false
```

With Docker Compose, the setting belongs in `compose.config.yaml`.